`seenEventIds` is a `HashSet<String>` that removes duplicate events when a Java client reconnects to a Claude Managed Agents session. The history loop fills it with the ID of every past event. The live loop then tries to add each new ID and uses `continue` when the ID is already present. Here `stream` is the already open result of `client.beta().sessions().events().streamStreaming(session.id())`.

```java
var seenEventIds = new HashSet<String>();
for (var past : client.beta().sessions().events().list(session.id()).autoPager()) {
    Optional<Map<String, JsonValue>> obj = past._json().orElseThrow().asObject();
    seenEventIds.add(obj.orElseThrow().get("id").asStringOrThrow());
}
for (var event : stream) {
    Optional<Map<String, JsonValue>> obj = event._json().orElseThrow().asObject();
    if (!seenEventIds.add(obj.orElseThrow().get("id").asStringOrThrow())) continue;
    // handle the event
}
```

Looping directly over `stream` takes Anthropic Java SDK 3.3.0+.